`--dry-run` makes `drop_block_probe.py` print the number of thinking blocks that it will replay, without sending any request. The script tests captured Claude API conversations against the preserved-thinking check found on models such as Claude Mythos 5.2. The printed number is the way to count `thinking` blocks in the captured assistant turns before a replay, and a capture that replays none cannot reveal a break.

```text
python3 shared/preserved-thinking-migration/drop_block_probe.py captures/ --dry-run
```